**Organization sync rules**

Organization sync, which reads a plugin marketplace repository added in organization settings on claude.ai, is stricter than Claude Code. It has tighter rules about the repository's visibility and about which plugin source types it accepts, and it rejects any plugin with a top-level `bin/` directory. A Team or Enterprise organization should check its repository against these rules before adding it in organization settings.